A message box without "Chat" and "Cowork" options doesn't mean that Claude Cowork's abilities are gone. They can be used from any conversation, with tasks executing in the cloud. Work that touches files or apps on the local machine is the exception to keep in mind, because Claude Desktop has to stay open for it. A user who sees this layout has the new Claude experience; Cowork itself, the feature for handing off multi-step tasks, belongs to paid plans.